Enterprise Frontier Safeguards (EFS) is scoped to the workspace: once a workspace has EFS on, it applies to every request in that workspace. A customer-managed key can encrypt the data of that workspace, and using such a key is optional. This holds when a company offers EFS to the customers it serves Claude to, which is in beta.